**My logs only say "API error". How do I add the status code?**

*Streaming with the Claude API in Python. I was about to parse the number out of the exception text with a regex.*

Skip the regex. When a stream raises `anthropic.APIStatusError`, the exception has a `status_code` attribute holding the status code of the API error. Bind the exception with `as e` and read `e.status_code`:

```python
try:
    with client.messages.stream(
        model="claude-opus-5-6",
        max_tokens=64000,
        messages=[{"role": "user", "content": "Outline a blog post"}]
    ) as stream:
        for text in stream.text_stream:
            print(text, end="", flush=True)
except anthropic.APIStatusError as e:
    print(f"API error: {e.status_code}")
```

If the same `try` also handles `anthropic.APIConnectionError` and `anthropic.RateLimitError`, list those two clauses first and keep `anthropic.APIStatusError` last.